**Incident review: one workflow run, three rate limits**

*Background.* Our catalog team used dynamic workflows in Claude Managed Agents (beta, header `managed-agents-2026-04-01`) to rewrite product descriptions. The agent wrote a workflow, a program that runs many agents, and its run ended with `program_error`.

*Finding the cause.* The `program_error` result named no cause, so we read the events of the failed threads. Each had a `session.error` of type `model_rate_limited_error`. Early ones carried `retry_status.type` of `retrying`, meaning the server was retrying and the thread was still working. The last ones said `exhausted`, meaning the thread had failed, and the workflow let that failure end the run. The sibling type, `model_overloaded_error`, is read the same way.

*Why requests were limited.* Model requests from a run's threads count toward the organization's Messages API rate limits for the model each thread uses. Our storefront traffic used the same model and drew on the same limits.

*A second limit.* On the rerun, a thread stopped with a `session.error` on its own stream whose message named a rate limit. The server caps how much all of an organization's sessions do each minute. The remedy is to wait a minute and then ask the agent to continue. With async tools, the server instead retries a tool call that meets this cap.

*A third limit.* Our monitor listed threads and events in a tight loop. Requests that retrieve or list the session, its threads and their events count toward the read limit for Managed Agents endpoints.

*Actions.*
1. Leave room for runs in the Messages API limits, or request higher limits.
2. Replace the polling loop with the session's event stream.
3. Add a one-minute wait before the continue message.